Aisha sells warehouse scheduling software, and one customer has had a good year with it. Her sales team wants that story written up for prospects, and she wonders where the numbers will come from.

They come from her. For a case study, the draft-content skill in the marketing plugin of Anthropic's anthropics/knowledge-work-plugins repository calls for a results section with metrics and tells Claude to prompt the user for that data. The customer quote is likewise a placeholder.

The full structure opens with a title emphasizing the result and a customer overview giving industry, size and challenge. A challenge section follows, then a solution section describing what was implemented. After those come the results section, the quote placeholder and a call to action. Aisha runs `/draft-content` with "case study" and her topic, and supplies her figures when asked.